**Q: What does `assist` mode do in the legal-clinic draft skill?**

`assist` is one of three values (`guide`, `assist` and `teach`) for `pedagogy_posture`, a setting in the supervisor's practice-area guide that the draft skill reads before drafting. The skill belongs to the legal-clinic plugin in Anthropic's claude-for-legal repository.

With `assist` set, Claude is told to produce the work product itself and to flag items for the student to review. The student's role is to edit, and the learning comes from reviewing the draft. This differs from the default `guide` posture, where the student is asked to draft each section first.